**`tool_choice` set to `none` for safe replays**

`tool_choice` can change between requests without invalidating thinking blocks on Claude API models with preserved thinking, such as Claude Haiku 5.5, because the check does not compare it. The Python script `drop_block_probe.py` uses this by setting it to `none` on every request that declares tools, so neither a server-side tool nor one of the application's own can be called during a replay. The `tools` set is compared. Taking one tool out of the capture to get the same effect turns every request into a `tool_set_changed` break.